**Is a federation rule enough for token exchange to work?**

*I created a service account, an issuer and a workload identity federation rule pointing at our production workspace on Claude Platform. Anything left to do?*

One step remains: token exchange needs the service account to be in the workspace that the rule names. Add it through the Admin API, shown here in the Python SDK with `sa` as your service account. Service account calls require an `org:admin` OAuth token.

```python
client.beta.organization.service_accounts.workspaces.add(
    sa.id, workspace_id="wrkspc_...", workspace_role="workspace_developer"
)
```

Use the same `wrkspc_...` value that you gave as the rule's `workspace_id`. The exception is the Default Workspace: a service account is already in it, so skip this call when the rule targets that workspace.